`s3:DeleteObjectVersion` is denied to everyone on two prefixes of a customer-held Enterprise Frontier Safeguards (EFS) bucket in Amazon S3. The Terraform bucket policy states it like this:

```hcl
{
  Sid       = "NobodyHardDeletesSlabVersions"
  Effect    = "Deny"
  Principal = "*"
  Action    = "s3:DeleteObjectVersion"
  Resource  = ["${local.bucket_arn}/slab/*", "${local.bucket_arn}/safeguards-data/slab/*"]
},
```

No request can permanently delete a version there while the statement is in place, so it has to be removed before the bucket can be emptied. `media/` is absent from the resource list, and the bucket's lifecycle rules keep removing `slab/` versions regardless.